**Blocking a configuration reload in Claude Code**

After a configuration change, Claude Code performs a reload, and a hook can stop that reload from happening. The exception is `policy_settings`, whose reload a hook can't block this way. For every other case, register a hook on the `ConfigChange` event and have it exit with code 2; what gets blocked is the reload following the change.